Mei, who manages laptops for a design studio, turned on cleanup of old work to cut clutter. The tasks disappear on schedule, yet slide decks and interactive pages made in them remain. She wonders whether she missed a setting.

Claude Desktop on third-party (3P) is working as intended. When `taskSessionRetentionDays` expires an idle task, automatic deletion removes the task, its copies of attached files, and its outputs. The task's live artifacts (interactive pages) stay. A conversation started from the home screen that is a task, as happens with Unified Claude on, is deleted the same way, and its live artifacts stay too.

Designs and decks made in a task, in a home-screen conversation that is a task, or in a Code session stay on the device until the user deletes them. To clear those, Mei has to ask the designers to delete them.